**Do not make the reviewer search for a numbered case**

"How should case 17 be classified?" cannot be answered until the owner of the Claude app opens the input set, locates that entry and works out which part is in doubt. The person building the eval already knows which lines raised the question and can include them. In the `/claude-api build-eval` workflow, a request to label or classify one particular case therefore carries a direct quote of that case's relevant lines in place of a bare number.